The `gotchas.md` file of the business-pulse skill, in Anthropic's small-business plugin, describes Gmail auth as "intermittently flaky." It warns that surfacing a raw auth error in the middle of the pulse, the business briefing the skill composes, looks broken and breaks the owner's trust in the skill. Its Bad example shows the pattern to avoid:

```
Claude: [Gmail auth error mid-composition]
        → "Error: Gmail authentication failed. Please re-authenticate."
        → pulse output stops or shows raw error in Watch List section
```